**What happens between attaching a PDF and reading the reply**

Before the model sees anything, the system converts every page to an image and pulls out that page's text, pairing the two. A model such as `claude-opus-5-6` then analyzes the document as a combination of text and images. Finally, material from the file goes into the response when it is relevant. This extract, analyze and respond sequence is how PDF support works in the Claude API, and all active Claude models support PDF processing.